A nonexistent path does not produce one uniform message in the Claude API memory tool's recommended handler strings. The short form, `"Error: The path {path} does not exist"`, is shared by `insert` and `delete`. A variant naming the origin, `"Error: The path {old_path} does not exist"`, belongs to `rename`. The longer `"The path {path} does not exist. Please provide a valid path."` is for `view`, and putting `Error: ` in front of that text gives the message for `str_replace`.